A commercial contracts manager spends his days on supplier and customer agreements, and the dispute side of the department rarely concerns him. Before he tries Claude with the team's system, he wants to see which actions exist for agreements specifically.

LawVu, the in-house legal platform that includes contract lifecycle management, publishes a tool list on its Claude marketplace page. Six of the listed tools have "contract" in their names:

- `create_contract`
- `get_contract`
- `get_contract_creation_schema`
- `join_contract`
- `add_contract_status_message`
- `delete_contract_status_message`

Going by the names, the set covers creating a contract, getting one, getting the creation schema, joining a contract, and adding or deleting a status message. Each of the six also has a counterpart on the matter side of the LawVu integration, such as `create_matter`, `join_matter` and `add_matter_status_message`.